**Q: Which models accept `tool_addition` and `tool_removal`? Picking a model for a new agent.**

On the Claude API, these blocks add or remove tools partway through a conversation while keeping the prompt cache, which an edit to the top-level tool definitions would invalidate. They need the beta header `mid-conversation-tool-changes-2026-07-01` or `inline-tools-2026-09-15`. By family, the supported models are:

- Opus: Claude Opus 4.8, Opus 5, Opus 5.5 and Opus 5.6
- Fable: Claude Fable 5, Fable 5.1 and Fable 5.2
- Mythos: Claude Mythos 5, Mythos 5.1 and Mythos 5.2
- Sonnet: Claude Sonnet 5.5 and Sonnet 5.6
- Haiku: Claude Haiku 5.5

Watch the Sonnet line. Claude Sonnet 5 does not support the blocks, even though Sonnet 5.5 and Sonnet 5.6 do.